# Code review: using a service account key file with Claude on Google Vertex AI

**Goal of the change.** A JavaScript script that calls Claude through Google Vertex AI should authenticate with the key file at `/path/to/service-account.json` and use the project `my-project-id` in the `global` region. The author added the dependency with `npm install @anthropic-ai/vertex-sdk` and submitted this:

```js
import { AnthropicVertex } from '@anthropic-ai/vertex-sdk';

const client = new AnthropicVertex();
```

**Comment 1: the dependency and import are correct.** `@anthropic-ai/vertex-sdk` is the Anthropic SDK for Google Vertex, and `AnthropicVertex` is its client class.

**Comment 2: the region and project are not in the code.** With an empty constructor, the client reads `CLOUD_ML_REGION` and `ANTHROPIC_VERTEX_PROJECT_ID` from the environment and runs the standard `google-auth-library` flow. That is valid usage, but this change calls for fixed values, and the constructor accepts them:

```js
const client = new AnthropicVertex({
  region: 'global',
  projectId: 'my-project-id',
});
```

**Comment 3: the key file is never named.** The version in comment 2 still relies on the default Google Cloud authentication flow, which the client uses automatically. To customize authentication, import `GoogleAuth` from `google-auth-library`, give it `scopes` and `keyFile`, and pass the instance as the `googleAuth` option.

**Suggested revision:**

```js
import { AnthropicVertex } from '@anthropic-ai/vertex-sdk';
import { GoogleAuth } from 'google-auth-library';

const client = new AnthropicVertex({
  googleAuth: new GoogleAuth({
    scopes: 'https://www.googleapis.com/auth/cloud-platform',
    keyFile: '/path/to/service-account.json',
  }),
  region: 'global',
  projectId: 'my-project-id',
});
```

The revision states the scope, key file, region and project in the constructor call, which covers everything that the change set out to do.